# Runbook: rolling back a plugin through the Plugins API

Use this when a bad plugin version is live in a Claude Enterprise organization. The served version is the one members get, and `POST /v1/organizations/plugins/{plugin_id}` changes it. Send the change, then act on the response.

**`401` or `403`.** A `401` means that `x-api-key` is missing or the key is not recognized. A `403` means that the key lacks the required scope, or that the plugin belongs to a member. The API refuses served-version changes, uploads, and default settings for a member's plugin or personal marketplace, though it permits deleting a member's plugin.

**`409`.** Check whether the target version's `content_scan` reads `processing`, and retry once the scan finishes. The status also covers a taken name and a conflicting upload in progress.

**`429`.** The rollback shares a limit of 60 writes per minute per organization with plugin and version creation, deletions, installation-setting changes, and marketplace updates. The service may also briefly lack capacity for another served-version change, upload, or validation. Wait the seconds given in `retry-after` and try again. The `anthropic-ratelimit-requests-*` headers describe the limit that applies, and on a `429` they describe whichever limit refused the request.

**`500`, `503`, or no response.** Send the change again. Changing the served version is safe to repeat, as are reads, validations, and setting an installation setting or a marketplace default.

**If the fix needs a new upload.** A body over 200 MB returns `413` (the cutoff for marketplace validation is 32 MB). An upload also returns `429` when the organization has exceeded its content-scan rate, and `retry-after` is handled the same way.